**`tab_id` in `read_network`, `read_page` and `screenshot`**

`tab_id` is an optional input parameter shared by three tools in the browser toolset of the Claude Platform's beta Messages API: `read_network`, `read_page` and `screenshot`. It is a string or null, and it names the tab that the tool acts on. When `tab_id` is omitted, each of these tools defaults to the active tab.

```json
{ "type": "tool_use", "id": "call_5", "name": "read_network", "toolset_name": "browser", "input": { "tab_id": "<tab_id>" } }
```